**Decision guide: does this quote line need a model, and which path applies?**

The rfq-to-quote skill in the Claude for Manufacturing plugin settles these questions line by line at step 7, the design step that builds an internal estimating model.

**Is there a routing for the current revision?** If so, skip step 7 and use the routing as the basis. Build a model only if the estimator requests a cross-check, and say which it is. The line still stops at Gate 3 for the estimator.

**Is the only routing for a different revision?** It is superseded. Treat the line as unrouted and name the superseded routing, so that no one prices from it.

**Is there no routing?** Step 7 runs.

**Do recorded actuals change the answer?** They do not. Actuals are rung 2, and the model is the cross-check that shows the estimator whether they are believable. Actuals marked `probable_standard` are not believable enough to justify skipping the model.

**Which geometry path applies?** Under the classification labeled R1, read `geometry_path` from the intake form line. If the form has no such field, classify from `source_documents` and state that this was done.

**Has the step found something intake could not see?** Reclassify and record why. A C2 line (built from the drawing) becomes a B line (adapted from a prior part's model) when the estimator names a different part's model on file as the starting point. An earlier revision of the same part never triggers that change.

**Did the planned path actually run?** Report the one that did. A path B line built from the drawing because the prior model was missing is reported as C2, with the reason. Labeling it B would tell the estimator that a prior part's proven geometry was reused when it was not.